Firewall teams running MCP tunnels in Claude Enterprise can either update a hostname list when it grows or write a rule that already covers new relay names. On the first path, you list `elm.relay.anthropic.com` and `maple.relay.anthropic.com` and rely on the notice that Anthropic provides ahead of adding a hostname. On the second, an added tunnel client hostname passes without any edit to the firewall. The entry that makes this possible is `*.relay.anthropic.com`.